# Ask an Integrator: "Which ID Goes in slack_channel_id?"

*I copied a channel ID out of Slack and planned to pass it to the Claude Tag API to attach a Bundle. A colleague says that's the wrong ID. Who is right?*

Your colleague is. A Bundle, the named set of access that Claude uses in Slack, is attached with the channel's `slch_` ID, and that value differs from Slack's own ID. In the Python SDK, the Bundle's `capp_` ID comes first and the target follows:

```python
client = anthropic.Anthropic()

target = client.beta.organization.claude_tag.bundles.targets.create(
    "capp_011CZkZjLP1cWxj5EtMmdgbq",
    target={
        "type": "slack_channel",
        "slack_channel_id": "slch_011CZkZmRt4vNq8sHbYw2KdX",
    },
)

print(target.id)
```

If the channel has no `slch_` ID, it has not been set up. Only channels and workspaces that are set up receive an ID in the API, and attaching will never set a channel up for you.

Check your credentials as well. The Claude Tag API is a beta open to Claude Enterprise organizations only. On top of its general prerequisites, `ANTHROPIC_API_KEY` must contain an Enterprise Admin API key, with `write:claude_tag` for changes such as this one and `read:claude_tag` for lookups.

Look at who is in the channel before you run the call. Its members can use the Bundle through Claude, so a sensitive Bundle goes only on a private channel.

Finally, save what `print(target.id)` shows. The response is a Bundle target, meaning one attachment of a Bundle to a channel or workspace, and its ID looks like `btgt_011CZkZpBv9yQd6wKhAr8MnU1CZkZwPd5fSj8tMxUr3ZcH`. Detaching later requires that target ID together with the Bundle's `capp_` ID.